A development environment test is the last item on the Claude Opus 5.6 migration checklist for Messages API code. Run it before you switch production traffic, from any starting model. Changing only the model ID can make requests that work on your current model return a 400 error on Claude Opus 5.6, and a development test lets you see that ahead of the switch.